**Briefing: when `quickdesign spy add` cannot resolve a Facebook URL**

**Situation.** A user has approved adding a brand to Spy Brands, QuickDesign's competitor ad library, and Claude has passed the brand's Facebook page URL to `quickdesign spy add`. The command answers with a 400 error:

```
Could not resolve "..." to a numeric Facebook page ID
```

**Cause.** A page URL identifies the page by its slug, the handle in `facebook.com/<slug>`. QuickDesign's backend service, the BFF, has to convert that slug into a numeric ID, and it does so with a Playwright probe of the Ad Library. The QuickDesign skill reports that the probe fails for about 10-20% of slugs. Examples include a page that was renamed, a page that is geo-restricted, and a brand whose URL handle is not obvious. The 400 error signals that the probe has given up.

**What Claude avoids.** The skill tells Claude not to keep retrying variants of the URL.

**What Claude does next.** It asks the user, in one short question, for the numeric page ID, which appears as the `view_all_page_id=` value in the URL of the brand's Meta Ad Library page. Running `quickdesign spy add <numeric-id>` with that value leaves Playwright out altogether.

**If the user doesn't know how or declines.** The fallback is to skip, and the skill rules out looping on the request. Claude says the brand can't be added in this turn and continues with the pieces of the original task that are independent of it.